A teacher or school staff member who wants to use AI to help students learn, without giving up the mission and values behind the work, needs practical skills for working with it. Claude Academy offers training for that purpose, organized around the 4D Framework (Delegation, Description, Discernment, Diligence) and applied to everyday education tasks. The course that serves this audience is titled "AI Fluency for pK–12 educators."